**MET, NOT_MET or INSUFFICIENT: scoring coverage criteria**

Every requirement in a coverage policy ends up with one of three labels, MET, NOT_MET or INSUFFICIENT, based on what the clinical data extracted from the provider's documentation supports. Alongside the label, Claude is asked to record the evidence it found and a confidence value. The sample record uses the fields `criterion_number`, `criterion_text`, `status`, `evidence` (a list of findings), `notes` and `confidence`; its example criterion is MET with a confidence of 95. This per-criterion scoring is the medical necessity assessment, Step 5 of the Intake & Assessment subskill in Anthropic's Prior Authorization Review skill (anthropics/healthcare repository).